A developer wants UX issues found in an app running in a phone simulator. An analyst wants local files and connected tools turned into a formatted competitive analysis. Someone else needs work done in an internal dashboard or a specialized team tool that lacks a connector. All three jobs involve apps and files on the person's own machine, which is what computer use in Claude Cowork is suited to. Pro, Max, and Ultra users can try it in beta through Claude Desktop for macOS or Windows.